A URL of the form `https://<host>/owner/repo/issues/123` is what opens when you click an issue mention in Claude Code while working in a GitHub repository. Claude Code picks this pattern when your git remote points to github.com or to a GitHub Enterprise host, and that host fills the `<host>` position. The text Claude wrote must be a two-part issue reference, `owner/repo#123`, shown in a terminal with hyperlink support.